**I'm fairly new to the Zoom plugin for Claude. My understanding is that I should take endpoint paths from the Tasks reference file and only look at the examples folder to see how calls fit together. Have I got that straight?**

Yes. In the partner-built Zoom plugin from Anthropic's knowledge-work-plugins repository, the file `skills/rest-api/references/tasks.md` is meant for endpoint discovery and inventory, meaning finding out which Zoom Tasks API methods and paths exist. The rest-api skill's `examples/` directory, which the file refers to as `../examples/`, is for orchestration patterns. The reference warns against treating those examples as the canonical source of path names, so look a path up in `tasks.md` when you need its exact form.